**Hiding the query string on the Claude redirect**

*When my app starts Sign in with Claude, I can see `state`, `nonce`, the scopes and so on in the address bar. Any way to keep those server-side?*

Yes, with a pushed authorization request. In the basic flow, your back end puts the client ID, redirect URI, scopes, `state`, `nonce`, and code challenge in the query string of `https://auth.claude.com/oauth/authorize`, so they pass through the browser. A pushed authorization request is the option for keeping that URL's values out of the browser.

It changes the first step of the sign-in, where you send the user to Claude, and it costs one additional request from your back end. Sign in with Claude is in beta, so its endpoints and parameters can change.